**Lucid connector: working with existing documents**

The Lucid connector in the Claude marketplace does more than create new Lucidchart diagrams. It also works with the Lucid documents a user already has, supporting four actions from within Claude: searching them, retrieving them, sharing them and summarizing them. Its marketplace listing describes the integration in this role as "a digital bridge" and says these actions happen instantly.